**Copying `org_limit` back into the workspace**

*To undo a custom cap on a Claude workspace, I set `requests_per_minute` to 4000, the same as our organization's limit. That restores inheritance, right?*

It doesn't. Any integer you send is stored as a workspace override, even one equal to the organization's number. Inheritance returns only when the override is cleared with `null`. POST this body to `/v1/organizations/workspaces/{workspace_id}/rate_limits/{rate_limit_id}` in the Rate Limits API:

```json
{"limits": [{"type": "requests_per_minute", "value": null}]}
```

Omitting the type from a request won't do it either, since unnamed limiter types stay as they are and the override survives. If the type has no override to begin with, sending `null` changes nothing. The cleared limit takes effect within about an hour, and this endpoint isn't available on Claude Platform on AWS.